A daily, per-person view of a week of Claude Tag spend combines a date range, grouping by Slack user, one-day time buckets and a filter for Claude's usage in Slack. Three headers accompany it: the API version, the beta header and an API key scoped to `read:analytics`. On a Claude Enterprise plan, the curl command below sends all of that to the Analytics API's beta cost endpoint, `GET /v1/organizations/analytics/cost`.

```bash
curl --globoff "https://api.anthropic.com/v1/organizations/analytics/cost?starting_at=2026-09-01T00:00:00Z&ending_at=2026-09-08T00:00:00Z&group_by[]=claude_tag_user_id&time_bucket_width=1d&products[]=claude-tag&limit=1000" \
  --header "anthropic-version: 2023-06-01" \
  --header "anthropic-beta: analytics-usage-cost-2026-08-24" \
  --header "x-api-key: $ANALYTICS_API_KEY"
```